**Anatomy of a request that drops mismatched thinking blocks on Claude Opus 5.6**

Picture a long planning conversation that must receive a revised tool definition as part of its move to Claude Opus 5.6. Migration work of this kind can itself break the prefix check, the test that the `system` prompt, `tools`, and messages before a resent thinking block are unchanged. A conversation may also carry an edit from earlier. When the edit is unavoidable, the request can tell the API to discard the blocks that fail.

```json
{
  "thinking": {
    "type": "adaptive",
    "display": "summarized",
    "block_binding": { "prefix_mismatch_behavior": "drop_block" }
  }
}
```

**`block_binding`** lives inside `thinking`, alongside `display` if the request sets one.

**`"drop_block"`** replaces the default outcome, a "bound to a different conversation" 400 error, with a successful request that lacks the reasoning in the dropped blocks.

**The header** `anthropic-beta: thinking-binding-controls-2026-08-01` travels with the field.

**Scope** is per request. Header and field both appear on each request left in the conversation.

Message Batches items start from a different default: an item that fails the check receives no error, and the API can drop the failing blocks.

Weigh the price before choosing this route. Besides losing that reasoning, dropping blocks can raise output tokens, which is why the setting is meant as a stopgap. The other option for the planning conversation is to finish it on the model it currently uses, leaving the migration changes, including the revised tool definition, for new conversations.